**Worked example: from peer multiples to a price per share in the initiating-coverage skill**

The equity-research plugin in Anthropic's `anthropics/financial-services` GitHub repository includes an initiating-coverage skill. Its Task 3 (Valuation Analysis) reference shows Claude how to value a target company using comparable companies ("comps"). All figures below are the workflow's made-up example.

Claude first chooses a primary multiple. For mature companies this is typically EV/EBITDA, which is enterprise value (EV) divided by earnings before interest, taxes, depreciation and amortization. The target's NTM (next twelve months) EBITDA comes from the financial model and is multiplied by three peer statistics:

```
Target Company NTM EBITDA = $550M (from financial model)

Median:           $550M × 13.8x = $7,590M
25th Percentile:  $550M × 12.5x = $6,875M
75th Percentile:  $550M × 14.1x = $7,755M

Valuation Range (Comps): $6,875M - $7,755M
```

The 25th percentile result is the conservative case and the 75th percentile result is the optimistic case. Together they bound the comps valuation range.

The median-based EV is then converted to a share price. Net debt (debt minus cash) is subtracted to reach equity value, which is divided by the share count:

```
Implied EV (Median)        $7,590M
- Net Debt                 ($450M)
= Implied Equity Value     $7,140M

Shares Outstanding         100M
Implied Price/Share        $71.40
```

Finally, Claude has to justify any premium or discount to the peer multiple. It compares the target's revenue growth and EBITDA margin with the peer medians and considers the target's market position. In the example, the target grows 17% against a peer median of 17%, and its margin is 23% against a peer median of 23%. Both are in line, so the conclusion is to apply the median multiple with no adjustment.